An integration engineer at a marketplace has three questions about his back-office assistant. What code runs a tool when it is called? How does a short progress line reach the app? And how can one tool hand its work to a separate model task?

The `commerce_common` package in Anthropic's anthropics/commerce-agents repository, shared by its shopping agent and merchant agent, answers them in two modules.

`execution.py` holds `BaseToolExecutor`, which covers dispatch, the failure ladder, skills, presentation, delegates and memory. That is the place for the first question, including what happens on failure. The same module holds `split_status`, which takes a call's `status` line and hands it to the host application.

`delegation.py` holds `DelegateExtension`, an isolated model task behind a tool. Delegates are among the things `BaseToolExecutor` covers, so he reads the two files together.